A platform engineer at an online tutoring company is scripting setup for Claude Platform on AWS. Her HTTP wrapper refuses to send anything without a workspace ID header, which leaves her stuck: the script's purpose is to make a new workspace, and no ID exists for it yet.

The wrapper is stricter than the platform. Inference and resource calls carry `anthropic-workspace-id`, but the Admin API's workspace endpoints don't require that header. They determine their target in one of two ways:

- Create and list operate on the organization.
- Get, update, and archive read the workspace ID from the URL path.

She makes the header optional for those five operations. To archive an old tutoring workspace such as `wrkspc_01AbCdEf23GhIj`, the script places that ID in the path. Her create call goes to the endpoint of the AWS region where the workspace should be bound.